Text comes out, while both text and images can go in: that is the input and output profile to plan around when a tool sends charts or photos to Anthropic's legacy Fable model. A single synchronous Messages API response from it tops out at 128K tokens, and the context window holds 1M tokens. These specifications belong to Claude Fable 5, which the Claude API serves as `claude-fable-5`. Images are an input only for this model, and its output is text.